**When a scheduled task lands on Auto after moving to the Enterprise Admin Console**

Two conditions put a Claude Desktop scheduled task on the **Auto** permission mode after migration to the Enterprise Admin Console. The task must have run on Auto or in bypass permissions mode before, and its tab must offer Auto when the device migrates. The tabs differ on the second condition. The Code tab has Auto available unless something disables it, namely a managed Claude Code setting that turns Auto mode off or a value of `false` for the Auto key. The Claude tab needs that key explicitly set to `true`. The key is `autoModeEnabled`.